**Q: Ramp's connector can write. Can I have Claude approve the outstanding bills while it's closing the month?**

Not as part of the close. The month-end-prep skill in Anthropic's Small Business plugin acknowledges that Ramp can write but uses it read-only, pulling card spend, bill status and account balances. Approving a bill or marking it ready to sync belongs to a different skill, `ap-processor`, which sits behind its own payment gate. One more caution applies when both expense tools are in use: Ramp reimbursements overlap with Expensify, so month-end-prep tells Claude to count them once.